**How many runs does a shared skill change take?**

One. If two Claude API agents list `../skills/pr-summary` under `skills` and you revise that skill's `SKILL.md`, a single `ant apply` (`ant` CLI 1.30.0 or later) updates the skill and both agents. You don't edit the agent files or apply a second time. An edited agent reaches the resources that point to it in the same manner. The mechanism is version pinning: path references to agents and skills are pinned to whichever version was just applied.